Before pitching a new tool to his director, a staff engineer wants evidence that its vendor relies on it and that it changes how much real feedback a change receives. For Code Review in Claude Code, Anthropic supplies both. The company says it runs Code Review on nearly every pull request (PR) internally. In its March 2026 announcement it gave a before-and-after figure: before Code Review, 16% of its PRs got substantive review comments, and with it, 54% do. The engineer should present these as Anthropic's own numbers from its own codebase, reported in March 2026, and cite them as 16% rising to 54%.